Mixing pinned and unpinned agents in one multiagent setup breaks a rule of the Claude Managed Agents beta, and so does mixing `"us"` with `"global"`. The agent that holds the `multiagent` configuration and every agent it lists need an identical inference geo pin or no pin at all. The rule spans both `subagents` and `workflows`, covering each agent in their `predefined_agents` lists (`PredefinedAgents` in the C# and Go SDKs, `predefinedAgents` in Java and PHP).